**Ambiguity as a cause of structured output errors in the Claude Agent SDK**

An agent that cannot tell what output is wanted has a harder time returning JSON that matches your schema, and an ambiguous task is one of the typical reasons structured output generation fails in the Claude Agent SDK. The preventive step, in both the TypeScript and Python SDKs, is to use clear prompts. It sits alongside two schema-side practices: keeping schemas focused and making fields optional when the task might lack the information.